**Where candidate matches come from in TRES invoice and bill matching**

To show a user numbered candidate matches between ledger transactions and ERP records, the TRES Finance plugin's `tres-invoice-bill-matching` skill can draw suggestions from three TRES queries. Fetching invoices brings suggestions embedded in the result, and the query for that is `erpInvoices`. Bills arrive with embedded suggestions in the same way through `erpBills`. Pre-computed suggestions running from a sub-transaction to an invoice come from a separate query named `subTransactionToInvoiceMatchSuggestions`.